Mei is building a wedding-invitation designer. She wants couples to see each suggested style, and she has been scanning Claude's prose with regular expressions to pull out sample markup.

The `AskUserQuestion` tool in the Claude Agent SDK can hand her that markup as structured data. Anthropic's TypeScript AskUserQuestion HTML previews demo turns previews on with this option:

```ts
toolConfig: { askUserQuestion: { previewFormat: "html" } }
```

When Claude calls `AskUserQuestion`, the server's `canUseTool` callback fires and receives the questions. Each option's HTML fragment sits at `questions[].options[].preview`. Without `previewFormat: "html"`, an option carries only `label` and `description`.

Mei should expect two things. The SDK strips `<script>` and `<style>` tags before the callback sees the fragment, and some options, such as those of yes/no questions, may arrive with no preview, so her client has to render both cases.